Order of precedence, in Claude Tag, is the sequence in which Agent Proxy consults Bundles in an Anthropic-hosted environment. It begins with Bundles attached to the Slack channel, including those that a claude.ai rule applies in many channels. Next come the workspace's Bundles, then Slack defaults Bundles, which cover every workspace, then wider ones such as the organization's. Checking stops at the first level with a matching domain entry (allow or block rule) or Bundle credential. Read-only entry priorities, wider-level credentials and channel-only access are exceptions. The Claude Tag API is beta and Claude Enterprise only.